Prompt caches on the Claude API are model-scoped. A prefix cached while using one model is not readable by another, so changing `model` in the middle of a conversation invalidates the entire cache. For example, moving a conversation from Claude Opus 5.6 to Claude Sonnet 5.6 gives no cache hits on the earlier history, even when `tools`, `system` and `messages` are byte-identical.